**We never had Legacy ZDR, and we're about to need a BAA. Can one Claude Platform organization handle both EFS and the health data work?**

One organization isn't enough. A company that has or needs a Business Associate Agreement (BAA), and has no Legacy Zero Data Retention (ZDR), divides the work in two. Enterprise Frontier Safeguards (EFS, in beta) runs in an organization that has no protected health information (PHI) in any of its workspaces. Workloads with PHI run in a separate organization that has HIPAA readiness turned on, which itself needs a BAA with Anthropic.

Splitting by workspace inside one organization doesn't meet the requirement, since the EFS organization must be free of PHI everywhere. EFS is not a HIPAA-eligible service and your BAA won't cover it.